**How do I confirm Claude Code Review is working after setup?**

Open a test pull request in one of the repositories you added, and make sure it's ready for review. Within a few minutes, a check run called Claude Code Review should appear. One exception applies: if you've already set that repository to Manual (@claude review), the review runs on request, so start the first one by posting this comment on the pull request:

```
@claude review
```

Newly added repositories start out reviewing after every push, so the comment is needed for this test only when someone has switched the repository to Manual.